**After a database restore of self-hosted Claude Managed Agents, how can I see which keys exist for my workers?**

Those are environment keys, the keys that workers authenticate with, and `cma-server-admin list-keys` shows them. First get your environment IDs from `ant beta:environments list`. Then, from the top directory of the old release's archive, run the command once per environment, passing its ID as `-env`:

```bash
echo "$ANTHROPIC_API_KEY" | ./cma-server-admin list-keys \
  -base-url http://127.0.0.1:8400 -env env_01595EKxaaTTGwwY3kyXdtbs \
  -key-file - -all
```

Replace the example ID with your own, and work in the terminal where your client points at the server. Check every environment, because keys revoked after the backup work again and keys created after it are gone.